**The two result families in the `zoom-mcp` skill**

The `zoom-mcp` skill, part of the partner-built Zoom plugin in Anthropic's knowledge-work-plugins repository, guides Claude's use of Zoom's hosted MCP server. It says two families of results matter most in search and retrieval. Recap-oriented results consist of the AI summary, meeting-linked documents, recordings and related assets. Recording-oriented results consist of cloud recording references and transcript-capable resources.